**Q: Writes fail with `529`, reads still work. Self-hosted Claude Managed Agents on Docker Compose. Can this wait until morning?**

Check the disk now. When requests that write data return `529`, Docker's disk may be full, and session volumes share that disk with the database. On a full disk, PostgreSQL can stop within minutes, and then your reads fail as well. On Linux, one way to check is:

```bash
df -h
```

If the disk is full, free space and restart PostgreSQL. If it has room, retry the request, since the server might simply be under load.